`claude mcp add` is the Claude Code terminal command that registers a Model Context Protocol (MCP) server, and it behaves identically in every shell, PowerShell and Command Prompt included. It is run in the terminal, outside a `claude` session. Its in-session counterpart is `/mcp`, which you type during a `claude` session to check and manage the servers that were already added.